**The serializer adds square brackets**

A food-delivery company's Node.js service passes nested objects to a query-string helper, which turns `{ created_at: { gte: start } }` into a bracketed name. The "activity since Monday" widget shows only a 400 `invalid_request_error`:

```text
Unknown query parameter: 'created_at[gte]'. Did you mean 'created_at.gte'?
```

Range filters in the Claude Compliance API, which bound results by a date or time, are written with a dot. The API refuses parameter names that an endpoint does not define, and for this near miss it suggests the right one. A flat key avoids the helper's nesting rule:

```js
const params = { "created_at.gte": "2024-03-01T00:00:00Z" };
```

Replacing brackets with dots across the whole codebase would be a mistake. The Safety Cases API is the exception, and its range filters do use brackets, for example `updated_at[gte]`.